Before committing to a launch plan, the product manager of a fantasy-football advice app asks a developer for a status check. The agent will run in sandboxes on the company's own machines and carry each user's roster preferences from week to week. Is that capability generally available, and does it need opting in?

The matching feature is memory stores in self-hosted sandboxes, part of Claude Managed Agents. A memory store holds the lasting copy of an agent's memories, and the company's own worker process downloads it into the sandbox and syncs changes back. Its status is beta, and the platform it is offered on is the Claude API. The beta header for it is:

```
managed-agents-2026-04-01
```

The developer records that exact value in the integration notes and marks the dependency as beta in the plan.